The type switch on `current.AsAny().(type)` is where Go code turns Claude Managed Agents stream events into visible progress. With the Anthropic Go SDK (beta), `current` is `stream.Current()`. The agent message case ranges over `event.Content` and prints each `block.Text`, and the tool use case prints the tool's name from `event.Name`.

```go
switch event := current.AsAny().(type) {
case anthropic.BetaManagedAgentsAgentMessageEvent:
    for _, block := range event.Content {
        fmt.Print(block.Text)
    }
case anthropic.BetaManagedAgentsAgentToolUseEvent:
    fmt.Printf("\n[Using tool: %s]\n", event.Name)
}
```